`has_more` and `next_page` control pagination on the Claude API's beta Get Cost By Dimension endpoint (`GET /v1/organizations/analytics/cost`). `has_more` is a boolean stating whether another page is available. When it is true, `next_page` holds an opaque cursor to send as the `page` parameter, with the other parameters unchanged; when it is false, `next_page` is null. A cursor can expire after the underlying data refreshes, in which case the request returns HTTP 410 and paging restarts from the first page.